Developers who want their service to show up inside Claude build a server that follows the Model Context Protocol (MCP), Anthropic's open standard for linking AI applications with tools and data sources. Once someone adds that server to Claude, it appears to that person as a connector. Building a connector for Claude therefore means building an MCP server, since MCP is the standard that connectors rest on.